**Q: Just checking: the leverage figure in the portfolio-monitoring skill from anthropics/financial-services uses net debt over trailing EBITDA, right, and not gross debt?**

Yes. The portfolio-monitoring skill, part of the valuation-reviewer agent plugin in Anthropic's repository, defines the leverage ratio as Net Debt / LTM EBITDA. The numerator is net debt, and the denominator is EBITDA (earnings before interest, taxes, depreciation and amortization) on an LTM, or last-twelve-months, basis. Leverage ratio is one of the financial KPIs that the skill tracks for a portfolio company, listed alongside cash balance and net debt, interest coverage ratio and free cash flow, among others.